**Pairing session: three fixes to a retrieval loop**

*Two developers look at a Python SDK script that calls `claude-opus-5` through the Claude Messages API. Its custom tool, `search_knowledge_base`, returns `search_result` blocks, which hold their own documents for Claude to cite.*

**Ines:** I want the search to run for every question. Can the request require it?

**Dev:** Yes. Force the tool by name in the first call, and retrieval runs each time:

```python
tool_choice={
    "type": "tool",
    "name": "search_knowledge_base",
    "disable_parallel_tool_use": True,
}
```

**Ines:** Then I read the call from `response.content[0]`.

**Dev:** That position isn't guaranteed to hold the `tool_use` block. Look for it by type:

```python
tool_use = next((block for block in response.content if block.type == "tool_use"), None)
```

**Ines:** After I run the search, where do the results go?

**Dev:** Record Claude's turn first. Then add a user message with a `ToolResultBlockParam`, imported from `anthropic.types`, that points back to the call's ID and holds your list of search result blocks. A second `create` call returns the cited answer.

```python
if tool_use is not None:
    results = search_knowledge_base(tool_use.input["query"])
    messages.append({"role": "assistant", "content": response.content})
    messages.append({
        "role": "user",
        "content": [
            ToolResultBlockParam(
                type="tool_result", tool_use_id=tool_use.id, content=results
            )
        ],
    })
    final_response = client.messages.create(
        model="claude-opus-5", max_tokens=1024, messages=messages
    )
```

**Ines:** Is anything else needed for the citations?

**Dev:** Each block in `results` needs `citations={"enabled": True}`, because the default is off. Set it on all of them, since search results within one request must agree on that setting.